**Do I have to dig through response headers to get a request ID?**

*I want to send Anthropic a bug report from a TypeScript project that uses both plain and streamed calls.*

Usually not. The Anthropic TypeScript SDK copies the `request-id` response header into `_request_id` on the top-level object that most methods return. Include that value in your report. Nested objects and messages built from a stream lack the property; with `client.messages.stream()`, read `stream.request_id` in a `text` event handler or after `await stream.finalMessage()`.

```typescript
import Anthropic from "@anthropic-ai/sdk";

const client = new Anthropic();

const message = await client.messages.create({
  max_tokens: 1024,
  messages: [{ role: "user", content: "Hello, Claude" }],
  model: "claude-opus-5-6"
});
console.log(message._request_id);

const stream = client.messages.stream({
  max_tokens: 1024,
  messages: [{ role: "user", content: "Hello, Claude" }],
  model: "claude-opus-5-6"
});
await stream.finalMessage();
console.log(stream.request_id);
```